**From challenge to authorization code inside Zoom**

To obtain an authorization code while the user stays in Zoom, a frontend needs Zoom to display an "Authorize" popup and the user to click "Allow". The popup is triggered by handing Zoom a PKCE challenge and a state value fetched from the backend at `GET /api/auth/challenge`:

```javascript
await zoomSdk.authorize({ codeChallenge, state });
```

After approval, `{ code, state }` arrives through the `onAuthorized` event and is forwarded to `POST /api/auth/token`. This sequence is the In-Client OAuth flow shown in the `zoom-apps-sdk` skill of the partner-built Zoom plugin in Anthropic's `knowledge-work-plugins` repository.